Tomás maintains a morning health report for a retail chain whose project uses Claude on Google Cloud's Agent Platform with its own Cloud Storage buckets. His script marks a region green once its bucket is in use and looks no further, and he suspects that it misses later problems.

The Claude API's Get Google-Managed Project Data Controls endpoint (`GET /v1/organizations/providers/google/projects/{project_number}/data_controls`) gives him more to read. It is in beta, requires `anthropic-beta: google-managed-data-controls-2026-09-01`, and covers projects his organization has proved it owns.

A region in the enabled `storage` control's `status` map with `type` `active` has a configured bucket that passed verification, and the region applies it. The entry also carries `validated_at`. Its `failed_checks` array lists the checks that the latest reported daily verification failed and is empty when that verification passed. Tomás should show green only when the region is `active` and `failed_checks` is empty.